**Q: I assumed that clearing old tool calls with context editing would lower my Claude API bill, since fewer tokens get sent. Why didn't it?**

Context editing, which clears old tool uses or thinking on the server side, exists to make room in the context window. It is not a savings lever. Each clearing pass rewrites the cached conversation, so it works against prompt caching, and you pay for a new cache write. In the run measured for Anthropic's platform docs, context editing cost more than it saved. Turn it on when a long agent loop needs space in the window, and limit the expense by making clears infrequent and large instead of clearing on every turn.